An organization owner who wants a team to research nonprofits and foundations in Claude starts in Admin settings and opens Connectors. From there, the owner chooses Browse connectors, runs a search for Candid, picks it, and finishes by selecting Add to your team. This path applies to Claude Team and Enterprise plans, and it adds the Candid connector, the beta integration that connects Claude to Candid's nonprofit and philanthropic data.